One container image can run in every environment when its Workload Identity Federation settings come from outside the code. Each environment supplies its own `ANTHROPIC_IDENTITY_TOKEN_FILE`, `ANTHROPIC_WORKSPACE_ID`, `ANTHROPIC_SERVICE_ACCOUNT_ID`, `ANTHROPIC_ORGANIZATION_ID` and `ANTHROPIC_FEDERATION_RULE_ID`. The Anthropic SDK then finds its Claude API credentials by itself, looking to environment variables or the active profile. That lookup happens when the client is built with no arguments, the form recommended for production and shown here in Python:

```python
from anthropic import Anthropic

client = Anthropic()
```